**A short command in place of a pasted paragraph**

Rafael coordinates volunteers at a food bank. Whenever a handbook page needs tidying into markdown, he pastes a long paragraph of instructions to Claude. The developer who built the group's document-management Model Context Protocol (MCP) server wants to shorten this to a few keystrokes.

An MCP prompt, a pre-built set of instructions defined on the server, does the job. Claude Academy's example document-management server defines a prompt named `format` as a command: users type `/format doc_id`, with the document's id as the argument, to reformat any document into markdown syntax. In Python with FastMCP it is declared like this:

```python
@mcp.prompt(
    name="format",
    description="Rewrites the contents of a document in Markdown format",
)
def format_document(
    doc_id: str = Field(description="Id of the document to format"),
) -> list[base.Message]:
    # Return a list of messages
```

With the same setup, Rafael types the command and an id.